**Q: We set `sandbox.failIfUnavailable`, yet Claude Code on the web sessions start anyway. Shouldn't they refuse?**

They were changed to start. Claude Code 2.1.325, from November 13, 2026, made three kinds of cloud session start despite `sandbox.failIfUnavailable`: Claude Code on the web, cloud scheduled tasks and Cowork cloud sessions. The reason given was that the hosted container these run in has no command sandbox. Don't count on the setting to block those sessions from launching, and don't read a successful start as a sign that a command sandbox is active there, because the hosted container doesn't have one.